A veterinary clinic's appointment-reminder writer, built on the Claude API, now passes every example its developer studied during a week of prompt edits. The developer wants to call the work a success but suspects the edits only fit those examples.

The suspicion is well placed. In the `/claude-api hillclimb` workflow, which improves a Claude-powered app in rounds against a fixed eval (a set of scored test cases), the result is the test-set delta: the final score on the test set compared with the score at the starting point. Improvement on the cases read while iterating counts as process. Tuning on the same cases that produce the score is a way to fool yourself, so the developer keeps the examples used for reading and editing apart from the test set, and reports how far the test-set score moved from where it began.